**Q: I'm new to the Notion API and want to make my first call the way Anthropic's notion plugin does. What base URL and headers do I need?**

The endpoint reference of the notion-api skill, part of the notion plugin in the anthropics/claude-tag-plugins repository, sends every request to `https://api.notion.com/v1/`. Two headers go on all calls: a bearer token taken from `NOTION_API_KEY`, and a version header set to `2025-09-03`. A third header, `Content-Type: application/json`, is added whenever the request carries a body.

```
Authorization: Bearer ${NOTION_API_KEY}
Notion-Version: 2025-09-03
Content-Type: application/json          # on any request with a body
```

For Notion's official documentation, the skill points to `https://developers.notion.com/reference`.